**The Dependencies table in the claude-code-playground entry template**

The Dependencies table in `_template/README.md` of anthropics/claude-code-playground has one row per runtime or build dependency of an entry:

```markdown
| Name | Version | License (SPDX) | Source |
| --- | --- | --- | --- |
| ... | ... | ... | ... |
```

The license is given by its SPDX identifier, a short license label such as MIT, Apache-2.0, BSD-3-Clause or ISC. Anything that is not permissive must be flagged in the pull request. An entry without dependencies writes "None".